Claude Desktop on third-party (3P) has the same memory requirement on macOS, Windows and Linux (beta): 8 GB minimum and 16 GB recommended. The app runs a virtual machine on the device for tasks, in which Claude works with the user's files and tools, and that virtual machine uses up to 4 GB while it runs. A device with 8 GB or less can start the virtual machine, but tasks on it can run slowly.